**Q: Can I use `--transport` or `--server-url` to change how a server in my MCP Inspector catalog connects?**

Those two flags aren't for servers in a file. All three MCP Inspector clients (web, CLI and TUI) define `--transport <type>` and `--server-url <url>`, but both apply to ad-hoc targets only, meaning one server named directly on the command line without `--catalog` or `--config`. `--transport` takes `stdio`, `sse` or `http`, and `--server-url` gives the server URL for an SSE or HTTP connection. A typical ad-hoc run uses them together:

```bash
mcp-inspector --server-url https://api.example.com/mcp --transport http
```